Feedback and a large number of examples from one customer improved later models, by that customer's own account, and help also moved the other way when Anthropic sent engineers to try new model capabilities with its team. "The feedback loop goes both ways," said Walden Yan in an interview that Anthropic published. Yan is co-founder and CPO of Cognition, the startup that builds the AI software engineer Devin.